Picture a chat application on Claude Sonnet 5.6 whose third turn succeeds and whose fourth turn returns a 400, although the application's own code edited nothing. If the chat reaches a remote MCP server through the beta MCP connector and that server altered its tools between the turns, the change may be the cause. On Claude Sonnet 5.6, Claude Opus 5.6, Claude Fable 5.2 and Claude Mythos 5.2, such a change counts as a history edit. The advice for multi-turn Messages API code is to pin the tool list.